**`user_location` on the web_search tool**

`user_location` gives the web_search tool of a Claude Managed Agents agent an approximate location for localizing search results. Its `type` must be "approximate", the only precision supported. The remaining fields are optional: `city`, `region` and `timezone` each hold 1 to 255 characters, with `timezone` being an IANA identifier, and `country` is a two-letter ISO 3166-1 code in uppercase. The field is sent through the beta Create Agent endpoint with the header `managed-agents-2026-04-01`.

```json
{
  "name": "web_search",
  "user_location": {
    "type": "approximate",
    "city": "Los Angeles",
    "region": "California",
    "country": "US",
    "timezone": "America/Los_Angeles"
  }
}
```